A market research agent built on Claude Opus 4.8 has search tools attached, yet the logs show it often reasons its way to an answer with few calls. The developer, who lowered spend earlier by choosing `medium` effort, wants the agent to look things up more.

Claude Opus 4.8 tends to favor reasoning over tool calls, and in most cases this produces better results. When more tool use is wanted, the effort parameter, which trades intelligence against token spend, is a useful lever. Raising it increases how much the model uses tools, especially in knowledge work such as market research.

In agentic search and in coding, the `high` and `xhigh` settings show substantially more tool usage on Claude Opus 4.8. The developer can move the agent from `medium` to `high` or `xhigh` and compare the call counts in the logs.